Unified Claude, the combined chat and Claude Cowork experience on Claude Team plans, handles heavier tasks without leaving the conversation. When a task needs to run code or work with files, Claude continues that same conversation in the cloud and returns the finished work. Because the work carries on in the cloud, a task a member started on the web can be picked up on desktop or mobile.